Helen, an engineering manager, is filling in a form about her team's Claude agent. One line asks where the model does its processing and another asks where data is kept. She nearly wrote the same answer on both, because the agent is set to US.

Those are two separate settings. In Claude Managed Agents (beta header `managed-agents-2026-04-01`), the agent's `model.inference_geo` controls only where its tokens are processed. It says nothing about what the agent can read or where its data is stored. Storage geography comes from `workspace_geo`, a workspace setting that is immutable, so an agent update cannot change it.

Helen answers the processing line from `inference_geo`, or from the workspace's `default_inference_geo` if the agent is unpinned, and the storage line from `workspace_geo`. Together the two settings answer the questions a compliance review asks.